Four unrelated requests reach a support engineer in one morning: a feature question, a bug report, a query about a client's history and a general how-to. She wonders whether one tool can tell them apart.

The customer-research skill in Anthropic's customer-support plugin begins its workflow by having Claude identify which of four research types is needed. A **customer question** is something a customer asked that needs an answer, such as "Does our product support SSO with Okta?" An **issue investigation** gives background on a reported problem: "Has this bug been reported before? What's the known workaround?" **Account context** covers history with a specific customer: "What did we tell Acme Corp last time they asked about this?" **Topic research** covers a general topic relevant to support work, such as "Best practices for webhook retry logic". This sorting is step one, ahead of any searching.